InvokeModel is the API through which Amazon Bedrock's `bedrock-runtime` offers keep-tail compaction, Claude's beta pattern of summarizing older turns while recent ones stay word for word. On that route the `compact-2026-09-04` beta is sent inside the request body. The same feature is in beta on five other platforms as well: the Claude API, Amazon Bedrock, Claude Platform on AWS, Claude Models on Google Cloud (Google managed) and Microsoft Foundry.